Before launching an assistant for a ski resort's lift-status system, a developer sketches a small filter meant to stop the tunnel proxy from calling arbitrary public addresses. The risk in mind is SSRF, server-side request forgery, in which a server is tricked into making requests to places it shouldn't reach.

The proxy in an MCP tunnel on Claude Platform, which is in research preview, already restricts this. By default it dials only addresses in the RFC1918 private ranges:

- `10.0.0.0/8`
- `172.16.0.0/12`
- `192.168.0.0/16`

The resort's lift-status MCP server resolves to a `192.168.x.x` address, so it passes with no configuration. An upstream hostname that resolves outside these ranges produces `IP validation failed: <ip> is not a private address` in the proxy log. The default stops applying once `upstream.allowed_ips` is set, since that setting replaces it.